# Briefing: diagnostic options and listeners in Zoom Client View

**Scope.** This briefing covers the Zoom Meeting SDK Web Client View, a full-page meeting experience controlled by the global `ZoomMtg` object. The details follow the `zoom-meeting-sdk-web-client-view` skill in the Zoom plugin for Claude.

**Switches set at initialization.** `ZoomMtg.init()` has five advanced booleans. Debug logging stays off until `debug` is `true`. `patchJsMedia` applies media fixes automatically, `disableCORP` disables web isolation, and `leaveOnPageUnload` cleans up when the page closes. All three also default to `false`. Only `isShowJoiningErrorDialog` defaults to `true`, so a failed join shows an error dialog unless the option is turned off.

```javascript
ZoomMtg.init({
  leaveUrl: '/meeting-ended',
  debug: true,
  patchJsMedia: true,
  disableCORP: !window.crossOriginIsolated,
  success: () => console.log('SDK initialized'),
  error: (err) => console.error('Init failed:', err)
});
```

**Media signals during the meeting.** Listeners are registered with `ZoomMtg.inMeetingServiceListener`, which takes an event name and a callback. The audio/video group has four events: `onAudioQos`, `onVideoQos`, `onActiveSpeaker` and `onNetworkQualityChange`. The active speaker data is an array of `{userId, userName}` entries. The network data holds `level`, `userId` and `type: 'uplink'`. A level of 3, 4 or 5 is good, 2 is normal, and 0 or 1 is bad.

```javascript
ZoomMtg.inMeetingServiceListener('onAudioQos', (data) => {
  console.log('Audio QoS:', data);
});
```

**Participant signals.** Four user events use the same method: `onUserJoin`, `onUserLeave`, `onUserUpdate` and `onUserIsInWaitingRoom`. The `onUserJoin` data includes both `userId` and `userName`, whereas the network quality data lists only `userId` as an identifier.